An app for gym chains sends workout questions from dozens of fitness clubs to Claude Platform on AWS, and its developer wants each request traceable to the club that sent it. User profiles fit this need: each end customer gets a profile, and a request that carries the profile's ID is attributed to that customer.

The developer creates one profile per club in the app's own organization on Claude Platform on AWS, using that platform's base URL and authentication. The principal that makes these calls needs the user profile IAM actions, so the developer grants them before running the creation job. Because the profiles come from the same organization that sends the requests, no linking step comes first. Profiles that another organization created are a different case, covered by the guidance on requests that return a `400`.